**Our workers restart nightly. Where should the "use drop_block" decision live after a thinking-check 400?**

Store it with the session, somewhere that survives the restart. The Claude API returns this 400 when history before a replayed `thinking` block was edited, so resending the refused body doesn't help. Retry once with the `thinking-binding-controls-2026-08-01` beta header and this in the `thinking` object:

```json
"block_binding": {"prefix_mismatch_behavior": "drop_block"}
```

Then persist the choice so that every later request in the session sends it too. Handling it per request leaves the session broken for the next call. Strip the invalid thinking by hand instead where the setting can't be sent, where thinking is off, or after removing a secret, personal data or injected text. The edit itself still has to be found and fixed.